Which account sends a replay determines whether Claude Mythos 5.2 still has its earlier reasoning. Suppose account A generated a conversation and account B, which has no link to A, later resends it. The API discards the reasoning that A's requests produced. Routing the replay through A, or through an account linked to A, avoids the loss. The discarded content is the conversation's Claude Mythos 5.2 `thinking` blocks.